A team building a contract-drafting tool for law firms serves Claude to its own customers. One firm asks where safety data is stored and who reviews it, and the developer needs to know which API such an arrangement covers.

Enterprise Frontier Safeguards (EFS) for customer traffic fits here. It lets eligible customers use supported Claude models with their safety data in a bucket held by the vendor or the customer. Support comes through the Messages API, in beta. It is the only API listed for EFS customer traffic on each platform: the Claude API, Amazon Bedrock (bedrock-runtime), Claude Platform on AWS, and both the Anthropic managed and Google managed forms of Claude Models on Google Cloud.

The developer should therefore send these customers' requests through the Messages API with a model supported on the chosen platform. The company also needs Anthropic's approval to offer EFS.